A business development associate is drafting a competitor summary and must choose between clickable links in the sentences and numbered footnotes at the back. Her readers will want to check trial results and approval dates as they read.

The asset-comps writing style guide in Anthropic's anthropics/life-sciences repository prefers inline markdown links, written as `[descriptive claim text](source_url)`, for four kinds of content:

- Quantitative data that readers may want to verify immediately
- Clinical trial results and endpoints
- Regulatory approvals and dates
- Competitive claims about stage, timing or efficacy

Her summary consists largely of these, so under the guide a rival's trial phase, its reported endpoint and its approval date would each be linked right in the sentence. Numbered references are reserved for a few specific exceptions.